"Update when you move" is a setting that updates a custom widget in Claude for iOS as the user moves (custom widgets, which Claude makes in a chat, are in beta on Pro, Max, and Ultra). After it is turned on, iOS asks to always allow location, and the widget can access location in the background. The setting applies only to that widget, or to all of the user's location widgets in Claude app versions before 1.261218. The permission can be changed at any time in iOS Settings.